A technology reporter is writing about whether software flaws found by AI are being repaired as fast as they are reported, and he needs a dated figure from a company that does the scanning.

Anthropic gave one in its May 27, 2026 guide "Using LLMs to secure source code". As of May 22, 2026, Anthropic had disclosed 1,596 vulnerabilities as part of its own scanning of open source software. To Anthropic's knowledge, 97 of these had been patched.

The reporter should keep two qualifiers: the count is tied to May 22, 2026, and the patched number reflects what Anthropic knew of. Anthropic offered the gap between 1,596 and 97 as some indication of its main finding, that discovering vulnerabilities had become straightforward to parallelize while the bottleneck had shifted to verification, triage and patching.